**Q: Where does `/legal-clinic:client-intake` get the clinic's settings?**

From a configuration file that the skill tells Claude to load as its first action:

```
~/.claude/plugins/config/claude-for-legal/legal-clinic/CLAUDE.md
```

In Anthropic's legal-clinic plugin for law school clinics (repository anthropics/claude-for-legal), this file holds the clinic's practice areas, its intake templates, its supervision style, its jurisdiction and its flag triggers, meaning the conditions that cause an intake to be flagged for supervision. When a clinic covers several practice areas, the intake templates are kept per practice area. The client-intake skill instructs Claude to read this context before working through the intake workflow.